A repository you clone can arrive with its own `.claude/settings.json` or `.claude/settings.local.json`, and either file could name a different folder for Claude Code's auto memory. Claude Code handles this by applying its workspace trust rule for hooks to that folder choice whenever it comes from project or local settings. The key in question is `autoMemoryDirectory`, whose scope otherwise covers every settings file: user, project, local and managed.